`client.beta.organization` is where current Claude SDK releases expose the management endpoints for Claude Enterprise (claude.ai) organizations. These cover members and invites, usage and cost analytics, and a set of Enterprise-only endpoints: groups and group members (both read and write), custom-role reads, spend limits and the Claude Enterprise Analytics API. Every one is called with a scoped key, which the organization's primary owner creates in claude.ai.